**What a plugin manifest's `skills` entry should point at**

A skill in a Claude Code plugin isn't a lone file. It is a directory with a `SKILL.md` file inside. An author listing skills under `skills` in the plugin manifest should therefore give the directory, such as `./skills/review`, and not the file, such as `./skills/review/SKILL.md`. If the entry targets the file, Claude Code reports it as `path is a file; skills entries must be directories containing SKILL.md`.